**Post-incident review: the deploy that broke open support chats**

*What happened.* A support assistant built on the Claude API with Claude Sonnet 5.6 rebuilds its request on every turn from stored history plus a `tools` array read from configuration. An engineer reworded the description of the `lookup_order` tool and deployed. New conversations worked. Conversations already in progress returned a 400 on their next turn.

*Cause.* Editing an entry in `tools[]` mid-conversation does two things. It restarts the prompt cache, and it invalidates the thinking blocks that Claude produced earlier in that conversation. The assistant sent those blocks back with its history. On Claude Opus 5.6, Claude Sonnet 5.6, Claude Fable 5.2 and Claude Mythos 5.2, that request returns a 400 on every account, and other models that run the same check may reject it too.

*Remedy for open conversations.* The `tools[]` array now stays exactly as first sent. New wording travels in a `tool_addition` block on an appended system message, under beta header `inline-tools-2026-09-15`:

```python
{"role": "system", "content": [
    {"type": "tool_addition",
     "tool": {"type": "tool_definition", "definition": {...}}},
]}
```

The `definition` holds the full new tool, and it replaces the earlier one of that name from that point on. While the feature is in beta, the computer use and browser use tools cannot be defined like this; they are declared in `tools` and added by reference.

*Limits of the remedy.* That beta is offered on the Claude API, Claude Platform on AWS, Claude Models on Google Cloud (Anthropic managed) and Microsoft Foundry. A deployment without it has no block that changes a tool under the same name, so each conversation keeps its original tool text and revised text starts with the next conversation.